**`sshClientPath` with `%LOCALAPPDATA%\` in Claude Desktop on Windows**

`sshClientPath` could begin with `%LOCALAPPDATA%\`, the signed-in user's local app data folder, on Windows as of Claude Desktop v4.4212.0 (2026-10-29). The value counts only when machine-wide policy (HKLM) itself sets it as a plain string (REG_SZ), an administrator sets `sshTransport: system-openssh`, and Claude runs without administrator rights; otherwise SSH sessions do not connect. A configuration server must repeat the value and `sshTransport`, or the device's values go unused. The user can replace programs in that folder, so can bypass this key and `sshHostAllowlist`, and the program can see SSH passwords.